To keep arguments from being swapped by position, an internal helper in Anthropic's Python SDK whose constructor takes several arguments makes them keyword-only. CLAUDE.md in anthropics/anthropic-sdk-python pairs this with other conventions for classes. Attribute types appear above `__init__` in public classes, though internal ones may simply assign attributes there. Raising `NotImplementedError` in a body is not how abstract members are declared; `@abstractmethod` is. As `BaseAPIResponse` and `BaseClient` show, a base class puts the word first, following `BaseX` rather than `XBase`.